Your server may refuse an agent that names a web tool and keeps it enabled, while other agents carry on without web tools and report nothing. In self-hosted Claude Managed Agents, both outcomes follow from a workaround used when upgrading from version 0.16.0 or older: an `anthropic-messages` model gateway that won't accept web tools can break the new release's model calls. The workaround removes all `web_tools` settings.